**I end up writing the same status report in different versions for leadership and for the developers. Am I right that the Product Management plugin for Claude can tailor an update to who's reading it?**

Yes. The Product Management plugin in the Claude marketplace has a `/stakeholder-update` command that generates tailored stakeholder updates. Its listing names three audiences: executives, engineering, or customers. Your leadership version corresponds to the executive audience and your developer version to the engineering audience, and customers are covered as a third option. Communicating with stakeholders is one of the six parts of the product management workflow that the plugin covers, and `/stakeholder-update` is the command for that part.